**Two tool calls in one response, only one of them slow**

`claude-opus-5-6` called my custom tools `read_config` (instant) and `run_migration` (ten minutes) together. Is there a flag in the tool definition that stops the slow one from blocking?

**Answer:** The definition doesn't change. With async tools on the Claude Messages API, you make a call async through its first result. Answer `run_migration` with a running result, meaning a `tool_result` block with `status: "running"` and short `content` such as "Still running, job mig-7". Put the ordinary result for `read_config` in the same message, as usual. Send another `tool_result` for the migration call when it finishes. The request must declare the wait tool (`wait_20261101`), and only custom tools that the request defines can be async. The feature isn't available with batch processing.